Ben wrote a teardown script for a hackathon's Anthropic organization. It loops over five kinds of records and calls the same removal method on each, and TypeScript rejects three of the five calls.

The beta organization API in the Anthropic TypeScript SDK splits these resources into two groups. Federation issuers, federation rules and service accounts have `archive` and no `delete`; archiving is a POST to the record's `/archive` path. Invites and external storage have `delete` and no `archive`; deleting is an HTTP DELETE on the record's path. His script needs the right verb per resource.

```ts
const org = client.beta.organization;
await org.federation.issuers.archive(federationIssuerID, { ...params });
await org.federation.rules.archive(federationRuleID, { ...params });
await org.serviceAccounts.archive(serviceAccountID, { ...params });
await org.invites.delete(inviteID);
await org.externalStorage.delete(externalStorageID, { ...params });
```

`invites.delete` takes only the ID, while the other four also take a params object. `client` is the SDK client.